**`GatewayTimeoutErrorObject` and `APIErrorObject`**

`GatewayTimeoutErrorObject` and `APIErrorObject` are two of the nested error objects that an errored Claude API Message Batch result can contain. `GatewayTimeoutErrorObject` has the type `timeout_error` and the default message "Request timeout". `APIErrorObject` has the type `api_error` and the default message "Internal server error". Message wording can change in both cases, so code should check the type instead.